An IT administrator at a furniture retailer, Bilal, is documenting a marketing plugin that the web team has added to Claude, and he needs the exact names of its tools for his inventory. The plugin is Ploy, an AI marketing platform, and its Claude marketplace listing names each tool. The list includes these thirteen:

```
ploy_start
ploy_stop
ploy_send
ploy_answer
ploy_questions
ploy_read
ploy_mark_read
ploy_get
ploy_list
ploy_update
ploy_delete
ploy_recover
ploy_upload
```

Each of these names begins with the prefix `ploy_`. The listing gives the tools by name only, without descriptions, so Bilal records them exactly as written. They are part of a longer list that also holds tools such as `ploy_sites` and `ploy_visitors`. Ploy's documentation is at https://docs.ploy.ai/.